Holding a Legacy ZDR (legacy zero data retention) arrangement for the Claude API does not switch on zero data retention for Claude Code used through Claude Enterprise. Anthropic has to enable a different offering for that, and only qualified Claude Enterprise accounts can receive it. Everything else in the Claude Teams and Claude Enterprise product interfaces remains ineligible for ZDR. The lone carve-out is the ZDR offering for Claude Code on Claude Enterprise.